When an agency wants Claude Desktop connected to Claude for Government on all of its devices, delivering the app alone is not enough, since a fresh install connects to claude.ai. The devices also need a configuration profile that carries the Claude for Government address. For a production rollout, an administrator sends the installer and that profile to each device with the agency's device management system. This approach is the fleet deployment, as opposed to configuring a single machine by hand in the app's built-in configuration window.